The advisor tool is a server tool on the Claude developer platform, in beta as `advisor-tool-2026-03-01`. It lets the executor, meaning the model on the request, consult an advisor model mid-turn within that same request. The executor has to sit at or below the advisor. In the Building blocks program `04_advisor.py` from `anthropics/cwc-workshops`, Haiku 5.5 is the executor and the `advisor` tool is backed by Opus 5.5. Haiku 5.5 consults it at the judgment call and then writes the plan itself. The README suggests changing `EXECUTOR` to `claude-sonnet-5-5`.